**A loop over setting origins that trips on one key**

A script that walks a Slack channel's setting origins and reads `type` from each entry handles `enabled`, `model`, `environment_id`, `guest_policy` and `reply_mode`, which are single objects in the Claude Tag API's example response. It meets a list at `instructions`, such as `[{ "type": "slack_default" }]`. Claude's instructions in a channel combine text from every level, so `sources.instructions` must be iterated as an array. The Claude Tag API is in beta, for Claude Enterprise organizations only.